Priya leads a small platform team and has just cloned a repository that promises an AI helper for her incident channel. Before anything else, she wants to know which parts of the Slack side she can handle and which need someone with more authority.

The repository is the On-Call Kit (anthropics/oncall-kit on GitHub), and its file TAG-SETUP.md was written for her question. It explains how to get Claude Tag, which is @Claude living in a team's Slack channels, ready for the kit. The file separates what a team member can do alone from what only the Claude org Owner can do, and it supplies a message to send that Owner.

Timing matters too. Priya should finish the steps in TAG-SETUP.md before the kit's setup Phase 4, and Phase 0 will remind her to do so.